**A versioned, reproducible panel of queries**

Tracking whether AI answers appear, what citations show up and what traditional search engine results pages (SERPs) display can be organized around a query panel that spans different search intents. Designing that panel so that it is both versioned and reproducible is the job of one skill in the AI Search & SERP plugin, an Automations.app listing on the Claude marketplace. That skill is called `ai-search-query-panel`.